# Triage procedure for conversations in flight during a Claude Sonnet 5.6 switch

Some Messages API conversations are still open when a service adopts Claude Sonnet 5.6. They need attention because migration often changes the system prompt or tools, and Claude Sonnet 5.6 checks that everything before a returned thinking block (system prompt, tools and earlier messages) is unchanged. Failing this prefix check returns a "bound to a different conversation" 400 error by default.

**Step 1: identify the model being replaced.**

**Step 2a: it is Claude Sonnet 5.5 or Claude Haiku 5.5.** The check extends to thinking blocks from these two models. Reserve system prompt and tool changes for new conversations. For an open conversation that needs an edit or already contains one, pick between finishing it on the current model and dropping the failing blocks.

**Step 2b: it is Claude Sonnet 5, Sonnet 4.6, Sonnet 4.5, Sonnet 4 or Haiku 4.5.** The system prompt and tools can change together with the model. Look through the history first, though. If the conversation already holds blocks from a model with preserved thinking, drop the failing blocks as well.

**Step 3: drop blocks where required.** Send the `thinking-binding-controls-2026-08-01` beta header and set `prefix_mismatch_behavior` to `"drop_block"` until the conversation ends:

```json
{
  "model": "claude-sonnet-5-6",
  "max_tokens": 16000,
  "thinking": {
    "type": "adaptive",
    "block_binding": { "prefix_mismatch_behavior": "drop_block" }
  },
  "messages": [{ "role": "user", "content": "..." }]
}
```

The API removes the failing thinking blocks and lists them in the response's top-level `input_transformations` array. Use this setting as a stopgap, since dropping blocks can raise output tokens.